Crustdata's plugin for Claude, which supplies B2B contact and company data, includes eight tools that deal with companies. Seven have names starting with `crustdata_company_`, and the eighth is named for employee reviews. The Claude marketplace listing shows them with these exact names:

- `crustdata_company_search_db_v2`
- `crustdata_company_search_v2`
- `crustdata_company_search_semantic`
- `crustdata_company_search_by_technology`
- `crustdata_company_enrich_v2`
- `crustdata_company_identify_v2`
- `crustdata_company_technographics`
- `crustdata_employee_reviews`